One extra tool was all a fishing-charter app's developer meant to add. Her `captain.yaml` already listed the built-in toolset under `tools:`, so she ran:

```sh
ant beta:agents create \
  --tool '{type: custom, name: get_tides, description: Get tide times, input_schema: {type: object, properties: {port: {type: string}}}}' \
  < captain.yaml
```

The new agent had only `get_tides`. Anthropic's `ant` CLI merges a stdin body with flags, and a flag wins over the same top-level scalar or array field. For an array, the flag replaces the stdin array entirely and does not append to it. She needs both tools in the YAML file, or both as `--tool` flags.

Objects need more care. Set an object such as `model` on `beta:agents create` in the body or in flags, not both, because which side wins can depend on the `ant` version.